**Q: Why do some of my prompts get followed exactly while others drift? Is there a pattern?**

There is, and Claude Academy's course "AI capabilities and limitations" covers it under Steerability, meaning how much control your instructions really give you. Short, concrete, verifiable instructions steer a model reliably. The course's examples are "respond as a table" and "under 100 words". Steering starts to slip with long reasoning chains, abstract requests and demands for native precision. The course names two steerability failures to watch for: reasoning drift and letter-over-spirit. It helps you predict where instruction-following is tight or loose, and rewrite a wobbly instruction into one the model can actually follow.